**Q: My agent needs to produce Excel and PowerPoint files. Do I have to write and upload skills for that?**

No, Anthropic already provides them. Skills attached to an agent in Claude Managed Agents (beta) come in two types. Pre-built Anthropic skills cover common document tasks:

- `pptx` for PowerPoint
- `xlsx` for Excel
- `docx` for Word
- `pdf` for PDF

They are already available in every workspace, so there is no upload step. For your case, attach `xlsx` and `pptx` through the agent's `skills` array.

The second type is the custom skill, which you author yourself and upload to your workspace. Whichever type you attach, the agent uses it automatically when it is relevant to the task.